An engineer previously built a home-made coding agent in which one container held everything: the program deciding each step, the conversation log, and the secrets. Any script the agent ran sat beside all three. They want a design that separates them.

Claude Managed Agents (beta) does this by design. The agent loop, the session history, and vault secrets all stay outside the sandbox, which is the place where `bash` and the file tools run.

The agent loop runs on Anthropic's servers. Three things that you set limit it: the tool set, the permission policies, and the budget. A budget's amount is given in cents, so "500" means $5. For the coding agent, the engineer chooses only the needed tools, sets permission policies for them, and picks a budget, while the agent's scripts execute in the sandbox, apart from the loop.